Being asked to try again right after Google's consent screen, while opening the Claude Console for Claude Models on Google Cloud (Anthropic managed), is what happens when a required checkbox was skipped. On that screen, which Google doesn't always show, pick the same Google account you use for the Google Cloud console. Before clicking **Continue**, tick the box if it's offered. Its label reads **See, create, edit, and delete your Anthropic-managed Claude Platform resources**.